**Q: `aws` and my SSH-signed `git commit` fail when a script runs Claude Code with `-p` and the Bash sandbox enabled. I assumed sandboxed commands could see my credentials. What's going on?**

In Claude Code v2.1.341 or later, the Bash sandbox hides common credential locations by default. With the sandbox on, commands that depend on credentials, such as `aws` or an SSH-signed `git commit`, can therefore fail in a non-interactive `claude -p` run.

Retrying the command outside the sandbox may not rescue it. If that retry needs approval and nobody is present to grant it, the retry is denied. The fix is to set up the command's access to your credentials on the machine that runs the script.